# Briefing: what the matter-workspace skill leaves to others

**Subject:** the matter-workspace skill in the privacy-legal plugin, from Anthropic's claude-for-legal GitHub repository.

**Background.** The skill describes itself as a thin file-management layer for multi-client practitioners. It creates, lists, switches, closes and detaches matter workspaces, which are folders that hold one client's or engagement's context apart from the rest. Its instructions name four jobs that it does not do.

**Conflicts checks.** The skill runs none. Checking for conflicts is the job of the practitioner or the firm. The intake interview for a new matter captures what the user declares, and nothing in it amounts to a conflicts check.

**Retention.** Closing a matter archives it and does not delete it. The skill enforces no retention rule, and retention policy is out of its scope.

**Output routing.** Outputs are not auto-routed. A substantive skill, meaning the one doing the actual legal work, decides where to write. From matter-workspace it learns *which folder* is active, and it gets no direction on what to put there.

**Judging cross-matter access.** The practice-level CLAUDE.md, the plugin's practice profile, has a `Cross-matter context` flag that governs reading across matter folders. The skill forms no view on whether such access is appropriate. It reads the flag and obeys it.

| Question | How it is handled |
|---|---|
| Is there a conflict? | The practitioner or firm checks |
| How long is a closed matter kept? | Out of scope for the skill |
| Where is an output written? | The substantive skill decides |
| Is cross-matter access appropriate? | Not decided by the skill, which follows the flag |